**Q: I assumed the Klaviyo plugin in the Claude marketplace was just a small reporting add-on with three or four tools. Is that right?**

No, it is larger than that. The Klaviyo plugin in the Claude marketplace lists 24 tools, which are the named operations the plugin provides. They cover account details, campaigns, catalog items, events, metrics, flows, lists, segments, images and profiles. Many begin with `get_`, such as `get_account_details`, `get_flows` and `get_campaign_report`, but the set is not limited to those. It also includes `create_campaign`, `create_profile`, `update_profile` and `upload_image_from_url`, among others. Profiles have six tools and campaigns have five, making them the two largest groups.